Existing scores become a ranked, defensible comparison of design options without any new simulation being run. The numbers might sit in a simulation report or in the variant manifest output by the design-space-explore skill, or they might be an engineer's judgment, provided it is openly labelled as judgment. In the Claude for Manufacturing plugin, this reading and ranking is handled by trade-study-report, which performs no engineering analysis of its own.